The privilege-log-review skill in Anthropic's claude-for-legal litigation-legal plugin checks citations in two passes. In the first, Claude is to list every citation (rules, cases, statutes, local orders, record cites) and report "Found [N] citations." In the second, each one is checked against the text it cites, with no sampling and no stopping at the first five. A coverage report follows in this form:

```
Checked [N] of [M] citations. [K] could not be retrieved — verify manually. [J] confirmed. [I] flagged as potential miscitations. [H] flagged as misgrounded (cite exists but doesn't support the proposition).
```